**Credentials for `anthropic_beta_tunnel_certificate`**

The `anthropic_beta_tunnel_certificate` resource of the Anthropic Terraform provider manages a CA certificate attached to a tunnel. Its access rules are defined by reference to the tunnel resource: the API accepts the same credentials and the same organizations as it does for `anthropic_beta_tunnel`. To learn which credentials and organizations work for certificates, look at what is accepted for the tunnel resource.